The Helm chart for MCP tunnels on Claude Platform (research preview) runs the setup component, the `setup` binary from the `mcp-proxy` image, through its hooks and CronJobs. It supplies two flag values of its own. For `--output`, the destination that `setup` writes to, the chart passes `k8s-secret:<release>` in place of the in-pod default `k8s-secret:mcp-tunnel`. For `--token-version`, the change-detection string behind token rotation, the chart's initial value is `1`.